Nadia volunteers for a food bank and has been squinting at pale lettering on a flyer, guessing whether it stands out enough from the background. She works mostly by keyboard.

Claude Design's properties panel answers the question. Pressing Cmd+\ (Ctrl+\ on Windows) opens the panel and moves focus, the spot that receives key presses, into it. Color, font, and other pop-ups in the panel take focus when they open, and Escape closes them. When Nadia chooses a text color, the color picker tells her whether its contrast against the background is good or poor.

Pressing Cmd+\ (or Ctrl+\) again closes the panel. Focus then returns to the "Properties" button in the top bar.